Session events in the Zoom Cobrowse SDK track the state of a session between a customer and an agent. The Zoom plugin's cobrowse-sdk skill names three states that they track: connected, disconnected and end. The skill lists this tracking as the fifth and last item in its typical session flow, after the agent has joined with the PIN that the customer received.